A pet-sitting marketplace moved its support bot from a staging workspace to production in the middle of some open conversations. Those conversations logged `previous_message_not_found`, and a teammate began searching for a prompt edit.

No edit is implied. Cache diagnostics on the Claude API stores a fingerprint (hashes and token-count estimates) for each request that includes the `diagnostics` object, and `previous_message_not_found` only means none exists for the supplied `previous_message_id`. It is not evidence that the request changed. Typically the earlier request omitted `diagnostics`, came from a different workspace, or was sent too long ago, since fingerprints expire after a short period.

On the Claude API, comparing the `anthropic-workspace-id` response header of the two responses shows whether the workspaces match. To avoid the result, stay in one workspace, include `diagnostics` on every turn, and keep consecutive turns close together in time.